**How to Find the Remote MCP Tool for a Question About Pay, Expenses or Personal Details**

Remote MCP is the connector that Remote lists in the Claude marketplace. By the listing's account, it gives any AI tool a live, secure connection to Remote's global employment infrastructure. The listing gives its tools by name, so the steps below sort a question by subject and point to the tool names that match.

**Step 1. Check whether the question concerns payroll.** Four tools cover this subject. The calendar tool is `get_payroll_calendar`, the two payslip tools are `list_employee_payslip_files` and `get_payslip_breakdown`, and payroll outputs appear in `list_employee_payroll_outputs`.

**Step 2. Check whether it concerns expenses or contractor invoices.** Employee expenses have two tools, `list_employee_expenses` and `get_employee_expense_stats`. Contractor invoices also have two, the plural `list_contractor_invoices` and the singular `get_contractor_invoice`.

**Step 3. Check whether it concerns a bank account.** Banking data is named in `get_default_bank_account` and `list_bank_accounts`.

**Step 4. Check whether it concerns personal details.** The remaining personal data tools are `get_personal_information`, `get_home_address`, `get_emergency_contact`, and `get_employee_personal_info`. The first and last of these have similar names but are listed as separate tools.

A question about a contractor's invoice therefore stops at step 2, while a question about the breakdown of a payslip stops at step 1. A question about an emergency contact passes through to step 4.